**No manual beta opt-in in SDK code**

Does Python or TypeScript code for Claude Managed Agents (beta) have to remember which beta string each endpoint expects? It does not, as long as the calls go through the Anthropic SDK, which picks the value from the resource being used. For agents, environments, sessions, vaults, deployments and deployment runs it sends `managed-agents-2026-04-01`; for memory stores it sends `agent-memory-2026-07-22`, and a memory store request with both would fail with a 400. The header it fills in is `anthropic-beta`.

```python
# Python
client.beta.sessions.create       # anthropic-beta: managed-agents-2026-04-01
client.beta.memory_stores.create  # anthropic-beta: agent-memory-2026-07-22
```